Every ten minutes, a cron job at a fleet-telematics company checks whether the encryption key that it supplies for its Claude organization is still usable. The developer who inherited the job would prefer to be told when something breaks and when it clears.

Organization webhooks, which are in beta, carry that signal. On November 16, 2026, Anthropic added two event types for customer-managed encryption keys:

- `external_key.failed` was introduced for when the organization's key management service keeps refusing the key.
- `external_key.recovered` was introduced for when the key works again.

The developer's handler can open an on-call incident when `external_key.failed` arrives and close it when `external_key.recovered` follows. The failure event describes continued refusal by the key management service, so that service is the place to start investigating.